Midway through an incident, a ski resort's IT pair pause their shutdown steps to verify the credentials on the links between Claude and their lift-pass and lodging servers. The lodging link fails. They aren't sure where to pick up, or whether to inspect that link again when a later instruction mentions checking.

Both questions have set answers in the compromise response for MCP tunnels in Claude Enterprise. "Check each tunnel," where the engineer lists certificate authority (CA) fingerprints and an Owner compares them with **Certificates** and checks each token, is a detour. When it ends, go back to the step that sent you to it and continue from there, for example in "Archive the tunnel."

A tunnel that failed the check needs no second check, so the pair skip any repeat inspection of the lodging tunnel.